# Porting Claude Tag Domain Code Between SDK Languages

The Claude Tag API manages domain entries, the allow and block rules on a Claude Tag Bundle. It is a beta for Claude Enterprise organizations only, with the beta header value `experimental-claude-tag-2026-10-21`, and its domain calls need an Enterprise Admin API key plus the Claude Tag API headers. Some field names differ between SDK languages.

| JSON field | Java | PHP | C# and Go |
| --- | --- | --- | --- |
| `bundle_id` | `bundleId` | `bundleID` | `BundleID` |
| `read_only` | `readOnly` | `readOnly` | `ReadOnly` |
| `created_at` | `createdAt` | `createdAt` | `CreatedAt` |
| `updated_at` | `updatedAt` | `updatedAt` | `UpdatedAt` |
| `path_patterns` | `pathPatterns` | `pathPatterns` | `PathPatterns` |
| `bundle_domain_id` | `bundleDomainId` | `bundleDomainID` | `BundleDomainID` |

Two renames go beyond capitalization. Rust exposes `match` as `request_match`, and Ruby exposes `methods` as `http_methods`. C# and Go call the match object `Match`.

The `bundle_domain_id` field is what `DELETE /domains/{domain_id}` returns: the deleted entry's ID. The add and update calls, `POST /domains` and `POST /domains/{domain_id}`, return the entry itself, as does `GET /domains/{domain_id}`, while `GET /domains` gives a paginated list. All of these paths follow `https://api.anthropic.com/v1/organizations/claude_tag/bundles/{bundle_id}`.

Whatever the language, a returned entry has the type `bundle_domain` (Java reads it with `_type()`), an ID prefixed `apr_`, a read-only flag that is `true` for read-only entries, and creation and update times in RFC 3339 format.

The empty value of `match.condition` needs care when porting. This response field holds an extra condition on the request, written in Common Expression Language (CEL), and the API can't set it. When there is no condition, JSON shows `null`, Python and Rust show `None`, Ruby `nil`, Java `Optional.empty()`, and Go the empty string `""`.